**Q: `--max-idle 0` means "off", so I figure 0 also removes the cap on `--max-concurrent-calls`. Right?**

The value that turns this limit off is `-1`. On the `ant` CLI worker for self-hosted Claude Managed Agents (beta), `--max-concurrent-calls` controls how many tool calls of a session can run at the same time. Its default is `1`, so calls run one at a time. A higher value lets calls run concurrently, under the same rules as in the SDK.

```bash
ant beta:worker poll --max-concurrent-calls 3    # up to three at once
ant beta:worker poll --max-concurrent-calls -1   # limit off
```

If the poller has an `--on-work` script, it ignores the flag, which then belongs on the `ant beta:worker run` command started by your script.